A developer at an online language school has built a React classroom where students see their tutor's face. When the tutor shares a slide deck, nothing appears, and the developer wants to know which piece draws it.

In `@zoom/videosdk-react`, the official React SDK for Zoom Video SDK, that piece is `ScreenSharePlayerComponent`, which renders screen share streams. It takes a `userId` prop. The IDs come from the `useScreenShareUsers()` hook, which gets the users currently sharing their screen. To show the first sharer:

```tsx
const screenshareusers = useScreenShareUsers();

<ScreenShareContainerComponent>
  <ScreenSharePlayerComponent userId={screenshareusers[0]} />
</ScreenShareContainerComponent>
```

`ScreenShareContainerComponent` is the required container for screen share players, so the player sits inside it. The prop differs from the one on `VideoPlayerComponent`, which receives a whole participant as `user`. The Zoom plugin in anthropics/knowledge-work-plugins documents this component in its React hooks reference.